**Getting more detail when the base action misbehaves**

Verbose output from `act`, the tool used in running GitHub Actions locally, comes from adding the `-v` flag, as in `act push -v --secret ANTHROPIC_API_KEY="$ANTHROPIC_API_KEY"`. Runtime issues can be looked up in the GitHub Actions logs, and `console.log` is the suggested aid during development. All three tips come from the contributing guide for Claude Code Base Action, the GitHub Action in the anthropics/claude-code-action repository that runs Claude Code in workflows.